**Should I delete the `default-roles-` role from an agent's Keycloak user?**

*Keycloak added it by itself. I want each user minimal, so what exactly belongs on one?*

That role can stay. For self-hosted Claude Managed Agents, the rest of the user is strict. Each existing agent and each subagent gets a Keycloak user of its own, because Keycloak doesn't check `agent_id` in the workload authorization grants that the deployment signs. Ask the deployment's operator for the agent's ID and scopes, and then add the user without any group membership. On the **Role mapping** tab, assign the roles that correspond to that agent's scopes and nothing more. An agent that has two of the MCP server's scopes ends up with those two roles, next to the automatic `default-roles-` one.